Speed and consistency are the two media-model improvements that Runway ties to its agent's future. Faster generation would bring a shot back in seconds, letting a user test an idea and switch direction immediately, much as with a live collaborator. Models that keep a character, product or style steady from shot to shot would open up larger projects. These are expectations, described in Anthropic's customer story on Runway: the company anticipates that Runway Agent, which reasons with Claude, will improve with each advance in media models, Runway's own among them.